**From summary cards to asset tables: a reconciliation page layout**

Five metric cards in a grid give the overview, and collapsible asset groups, each with its own table, give the detail. Between them a toolbar offers a search input, three selects and a pill counting items. A title row sits above the cards, under a sticky header whose timestamp badge, next to the logo, records the time the page loaded. Two modal overlays (plug and auto-fill) and a bottom-right toast notification complete the layout. It describes the "Reconciliation Gaps" page generated by tres-recon-gaps in the TRES Finance plugin for Claude Code.